**Fixing an over-limit `MEMORY.md`**

`MEMORY.md`, the auto memory index in Claude Code, needs a rewrite once it passes its read limit of 200 lines or 25KB, because content past the limit doesn't load. Let Claude do the rewrite, or ask for it directly. The rewrite has three parts: keep one line per entry, move detail out into topic files, and merge or drop entries that have gone stale. You can also trim the index yourself.